Two workspaces are required when a Claude Platform vendor's customers ("end customers") apply to Anthropic directly for zero data retention (ZDR) on Covered Models. The workspace with ZDR serves end customers that Anthropic approved, and the workspace with 30-day retention serves all others. Until Anthropic approves an end customer, the vendor sends all of that customer's requests to models covered by its terms through the 30-day retention workspace.